`IMeetingSmartSummaryHelper` is deprecated in the Zoom Windows Meeting SDK. Its replacement is `IMeetingAICompanionSmartSummaryHelper`, which a developer obtains by calling `GetMeetingAICompanionSmartSummaryHelper()`. This mapping comes from the singleton hierarchy guide in the partner-built Zoom plugin in Anthropic's knowledge-work-plugins repository. The same guide places the getter one step below the AI Companion controller, so the full route to AI Smart Summary runs from the meeting service through two calls.

```
IMeetingService → GetMeetingAICompanionController() → GetMeetingAICompanionSmartSummaryHelper()
```